ZDR, short for zero data retention, is not available for the MCP connector. The connector is the beta Claude Platform feature that lets the Messages API reach remote Model Context Protocol (MCP) servers without a separate MCP client. Its ZDR eligibility is listed as `not-eligible`, and its data is retained according to the standard policy.